Half a dozen teams at Carvana, the online car retailer, were building multiplayer flows when Anthropic wrote its case study of the company. The term refers to collaborative work in which engineers and product managers take an idea or a bug through to shipping together, which the case study treats as a frontier bigger than triage. Those flows were being built on top of Claude Tag, an AI agent that works in Slack.